An events coordinator asks her developer for two small tools: one that produces join invitations for the whole organization's Zoom account, and one that clears out old recorded files across that account. The developer would like permissions that do those jobs and little else.

Zoom's Granular OAuth scopes, four-part permission strings in the form `{service}:{action}:{data_claim}:{access_level}`, include both. The Zoom plugin's OAuth skill, in Anthropic's knowledge-work-plugins repository, gives them as examples. `meeting:write:invite_links:admin` creates invite links for the account: the meeting service, a write action, the invite_links data type, and admin reach. `recording:delete:recording_file:admin` deletes recording files account-wide: the recording service, a delete action, the recording_file data type, and again admin reach. The developer requests the first for the invitation tool and the second for the cleanup tool.